`default_installation_preference` is a read-only string on each item of the `anthropic_beta_plugin_marketplaces` data source in the Anthropic Terraform provider. For an organization plugin marketplace, it is the organization-wide setting given to every Plugin in that marketplace that has no setting of its own. Its values are `required`, `auto_install`, `available` and `not_available`, and a value the API does not yet name is returned as stored. For a member's personal plugin marketplace it is null.